**Heard the acronym CMEK in a planning meeting about Claude. What does it mean in practice with AWS, and is there a shortcut for setting it up?**

CMEK stands for customer-managed encryption keys. With AWS KMS, your organization creates a key in its own AWS account, gives Anthropic access to that key, and then puts it to use in Claude Platform or Claude Enterprise.

The shortcut is Claude Code. Enter this prompt and Claude Code sets the feature up for you:

```text
/claude-api help me configure a customer-managed encryption key with AWS KMS
```

One exception applies before you begin: an organization whose Claude Console sidebar shows **Account managed by AWS** uses CMEK on Claude Platform on AWS instead of the standard AWS KMS procedure.